For three weekends, a piano teacher named Rafael has put off sorting out his finances because his lesson invoices are a mess. Some dates read "3/4", others "April 3rd". There are empty rows where he paused for holidays, and reminders like "paid cash, ask about May" are typed straight into cells. He thinks he must fix all of it before any tool can help.

Claude can work with the file as it stands. It handles inconsistent date formats, blank rows, notes in cells and mixed formatting, and it can take data that is incomplete. Rafael uploads the spreadsheet as-is and asks for a cleaner version with a dashboard, and Claude organizes the data during the process. His time is better spent making sure he has gathered all his records than formatting them beforehand.